**Preventing Claude from deleting mail in Claude for M365**

An admin can let Claude keep archiving and filing messages while forbidding it to send them to Deleted Items or Junk Email. The restriction holds no matter which permission mode a user has chosen. It also reaches the Microsoft 365 connector: its mail-deleting tools are blocked in whichever of Claude's Office add-ins has the setting. To apply it, list `mail.delete` in the `disabled_features` configuration key.